**`reply_mode: null` is judged by what the target stores**

`reply_mode: null` has no single meaning in the Claude Tag API, a beta for Claude Enterprise organizations only. The setting controls how Claude takes part in a Slack channel. On a workspace, `null` changes nothing. On a channel with no stored mode, it also changes nothing. On a channel that already stores a mode, the request fails with `400`, because a stored reply mode can't be cleared. To bring back Claude's default behavior in that channel, store this value instead:

```json
"reply_mode": {"type": "automatic"}
```